**Planning value creation after an acquisition**

For planning how to create value in a company once it has been acquired, Anthropic's anthropics/financial-services repository on GitHub offers a slash command whose stated purpose is "Build a post-acquisition value creation plan". A user may pass the name of the company as an argument but is not required to. The hint for that argument is written this way:

```
argument-hint: "[company name]"
```

This is the value-creation command, defined in the file `commands/value-creation.md` inside the repository's private-equity vertical plugin.